A file named REVIEW.md is one of the things participants write in Anthropic's Claude Code, Level 2 workshop. In the same step, titled "Review every pull request," they set up automated code review in GitHub. The stated aim is that every pull request gets reviewed, not just the participant's own.